**Preventing a moved `.config.json` from coming back**

An older Claude Code version can write `.config.json` back after you have moved it. The risk arises when multiple hosts share one home directory and one of them is out of date. For that reason, upgrading comes before stopping processes or moving files: bring all hosts to the version stated in the message (for example 2.1.319) or newer. The message in question is `Two Claude Code config files exist`, which reports both `~/.claude/.config.json` and `~/.claude.json`.